# Design note: a separate starting model and effort level for one team

**Goal.** Our Claude Enterprise organization keeps its organization default model for most members, while the data team starts new conversations on Claude Opus 4.7 at an effort level that we choose. The team works in chat, Cowork, and Claude Code.

**Mechanism.** We use a custom role with its own default model and default effort level. An administrator clicks the role to edit it (or creates a new role), opens the Models tab, and selects Claude Opus 4.7 under Default model. They then choose an option in the effort level dropdown list under Default model and click "Save changes."

**Membership.** Team members must have their role set to "Custom," since custom roles affect no one else. The team lead is an Admin, so her default model comes from the organization setting, as it does for members with the User or Owner role.

**Rejected alternative: Claude Code managed settings.** We considered controlling the team's models with an `availableModels` list in Organization settings > Claude Code > Managed settings. That list does apply to Claude Code cloud sessions, but it doesn't apply to Cowork or the unified Claude experience, where model availability is controlled in Organization settings > Models. We also leave the default model out of Claude Code managed settings, following Anthropic's recommendation to set it only in Organization settings > Models for consistent behavior across all Claude Code surfaces.

**Known exception.** If we turn on the model router (beta), Auto replaces the role default in the unified Claude experience for members who have it. The default model still applies in other products, such as Claude Code.